**`speed: "fast"` and `output-300k-2026-03-24` after a move to Claude Opus 5.6**

`speed: "fast"` asks for fast mode, and it returns an error when fast mode isn't available for the Claude Opus 5.6 request. `output-300k-2026-03-24` is a beta header that raises the batch output limit on Claude Opus 5.5 but has no effect on Claude Opus 5.6. Consequently, a batch request errors if `max_tokens` (`maxTokens` in Java and PHP, `MaxTokens` in C# and Go) exceeds the standard limit. Check fast mode availability before switching, and keep batch output within that limit.